An unpinned MCP tool list is one that is free to differ between requests of the same conversation. For preserved thinking on the Claude API, that makes it an indirect edit. The `signature` on each `thinking` block records the set of `tools`, so a changed set invalidates replayed reasoning on models such as Claude Fable 5.1 or Claude Haiku 5.5. The harness code does not have to rewrite the list itself for this to count. Reordering the `tools` array alone is not an edit.